**Decision guide: how the tabular-review skill builds its Excel file**

Anthropic's GitHub repository anthropics/claude-for-legal includes the corporate-legal (Corporate Counsel) plugin. Its tabular-review skill has a reference file, `references/excel-output.md`, titled the Excel Output Spec. The spec defines the workbook that the skill produces and calls it "the deliverable most deal teams will actually open." It sets out an order of preference for building that file.

**Is Claude in Excel / the Office agent available?** If so, Claude is to build the workbook directly in Excel through the Office agent. The spec prefers this path for three reasons: formatting is preserved, the reviewer stays in their native tool, and the cell-comment pattern is supported natively. That pattern belongs to the main grid, a sheet named `Review`, where each data cell carries a comment holding its supporting quote and location. The same information sits in a hidden `_source` column after each data column, written as `[quote] | [location]`, and the comment lets it surface on hover while the column stays hidden.

**If the Office agent is unavailable, is openpyxl installed?** The spec's second choice is openpyxl, and Claude checks for it with this command:

```
python3 -c "import openpyxl"
```

**If openpyxl is missing,** Claude offers to install it or falls back to CSV. The install command is:

```
pip3 install openpyxl
```

**If the output ends up as CSV,** an extra rule applies. On top of the formula injection defense that the spec requires for every output format, Claude must escape embedded commas, double quotes and newlines using RFC 4180 quoting.